**Recovery steps for a turn that ends too soon**

An agent loop on Claude Mythos 5.2 that sees a turn halt just after a tool call or tool result recovers in two steps. First, it resends the assistant message exactly as received. Second, it adds a `user` message answering every `tool_use` block in that message with one `tool_result`. The stop may be `stop_sequence`, `model_context_window_exceeded` or `max_tokens`. A trailing `thinking` block in that message can be a placeholder for the work left undone: a progress update (Claude API beta), which is absent when Resumable Messages is on.